**Decision guide: matching a task to an Allo tool name**

Allo is a Claude marketplace plugin that its listing presents as an AI-powered sales communication connector, one that keeps conversations and the CRM (customer relationship management system) in sync without switching tabs. From Claude, it covers sending and receiving SMS, pulling call transcripts and recordings, and managing CRM contacts and deals. The listing names its tools but does not document their inputs, so the matches below rest on the tool names.

*Is the task about calls or dialing?*
- Tagging a call points to `allo_add_call_tags`.
- Putting an entry in the dialing queue points to `allo_add_to_dialing_queue`.
- Looking at that queue points to `allo_get_dialing_queue`.
- Retrieving a call flow points to `allo_get_call_flow`.

*Is the task about summary templates?*
- A new template matches `allo_create_summary_template`.
- Retrieving one matches `allo_get_summary_template`.
- Removing one matches `allo_delete_summary_template`.

*Is the task about an agent or its knowledge?*
- To retrieve an agent, the matching name is `allo_get_agent`.
- To add a website as agent knowledge, it is `allo_add_agent_knowledge_website`.
- To remove agent knowledge, it is `allo_delete_agent_knowledge`.

A salesperson who wants to check the dialing queue and then tag a call would therefore look to `allo_get_dialing_queue` and `allo_add_call_tags`, both in the call and dialing group.